# Code review: helper functions and a new namespace in a Claude Code mod

A mod is a Claude Code plugin whose JavaScript or TypeScript hooks module contains functions that Claude Code calls when events happen. Each hook receives `$`, the mods API. Mods need Claude Code v2.1.287 or later. This review covers a JavaScript change that moves a helper into its own file and extends the API.

**Comment 1, blocking: the imported helper is an arrow function.**

```javascript
// notes.js
export const loadNotes = ($) => $.store.get('notes')
```

The hook imports `loadNotes` and hands it `$`. Validation rejects that with `a name bound to a function expression, outside the hook's own file`. Declare the helper with the `function` keyword instead:

```javascript
// notes.js
export function loadNotes($) {
  return $.store.get('notes')
}
```

Passing `$` across files this way requires Claude Code v2.1.299 or later.

**Comment 2, blocking: a helper is defined inside the hook body.** A function created within the hook cannot receive `$`, and a method cannot either; both fail validation. Move the helper to the top level of the hook's file, where passing `$` is allowed. The `read` and `update` functions used by `$.state` may also take `$`, so those lines can stay.

**Comment 3, approved: the greeter namespace.**

```javascript
on('engine.create', async ($, e, next) => {
  const api = await next(e)
  return { ...api, greeter: { hello: async ({ name }) => 'Hello, ' + name } }
})
```

This hook sits in the mod's `register` function and returns the API with a `greeter` namespace added, which makes `$.greeter.hello` available. Returning a namespace from an `engine.create` hook is how a mod adds one to the mods API.

Run `claude plugin validate` on the mod's directory after the fixes.